After a reorganization, a university's IT department has four new teams. Yusuf, its identity administrator, wants each team represented as its own set of people in the university's Anthropic organization. His Rust sync tool should first see which sets already exist and then make the missing ones.

RBAC (role-based access control) groups are the matching resource, and the Anthropic Rust SDK reaches them with `client.organization().rbac_groups()`. Listing and creating share the path `/v1/organizations/rbac_groups` and differ in HTTP method. `list(RbacGroupListParams)` sends `GET` and returns `Page<RbacGroup>` when awaited. `create(RbacGroupCreateParams)` sends `POST` and returns the `RbacGroup`. Yusuf's tool calls `list`, compares the result with the four teams, and calls `create` once for each team that is absent.

```rust
// list_params: RbacGroupListParams -> Page<RbacGroup>
client.organization().rbac_groups().list(list_params).await

// create_params: RbacGroupCreateParams -> RbacGroup
client.organization().rbac_groups().create(create_params).await
```